Halfway through a thread, a marketing intern asked Claude in Slack to rewrite the spring newsletter, then realized she meant the summer one. She deleted her reply, yet Claude kept working on spring.

Claude Tag, which is Claude in Slack channels and DMs, had already read the original. Deleting a reply sends it no signal at all. Editing is unreliable too: the edit arrives as a new update in the thread, Claude may or may not act on it, and it never undoes work already in progress.

To take something back, she says so in a new reply:

```
ignore that, do the summer newsletter instead
```

Her other option is a fresh thread, which gives a clean session. Deleting the thread's first message is a different case: Claude stops working there and the session closes.